**Numbering documents across a multi-turn Claude conversation**

A document that appears first within its own message is not necessarily document 0 when Claude cites it. Citations in the Claude API number documents over the whole request, starting from zero. If three documents were sent in earlier messages, the first document of the newest message has the number 3. Application code that shows sources should therefore collect every document content block from all messages into one ordered list, then look up the position that the citation reports in `document_index`.